A database that stops on a Docker Compose deployment of self-hosted Claude Managed Agents may have run out of disk because of session files. Nothing caps the size of a session's volume, and those volumes sit on the same disk that the database uses. Keep an eye on remaining space and clear some when it gets low. To see how large each volume has grown, run:

```bash
docker system df -v
```